A homeschool co-op instructor adapts one reading lesson and one science lesson without any standards connector attached. She wants to know how a reader could tell that nothing was looked up.

When the Learning Commons Knowledge Graph (KG) is not connected, the `k12-lesson-differentiation` skill from anthropics/k12-teacher-skills tells Claude to proceed from best knowledge and add a footer to the teacher plan. The wording depends on the subject.

For English Language Arts, the footer reads: "Generated without the Learning Commons KG. Standard text, prerequisite grounding, and learning components reflect general best practice."

For science, it reads: "Generated without the Learning Commons KG. PE grounding, OpenSciEd alignment, and progression reflect general best practice." PE stands for Performance Expectation.

The fallback applies only when the KG is absent. When it is connected, not calling it is a critical failure.